**Timeline: running the binder-gauntlet skill when time is short**

The binder-gauntlet skill, from the anthropics/life-sciences repository, checks computationally designed protein binders. Its checks are numbered A1–A11 (binding validation) and B1–B10 (developability). For campaigns with limited time, it sets this sequence.

**Start: controls.** A3 comes before anything else. It sends positive and negative controls through the same protocol as the designs, and it is repeated through each new protocol as that protocol is introduced.

**Every design round.** The shortlist gets B1–B4 (chemical liabilities, charge, hydrophobic surface, aggregation-prone stretches), B7 (designability), B8 (format and manufacturability) and A8 (self-association). These take minutes. The current top N designs also get A1 (re-prediction and pose agreement), A2 (monomer refold) and A5 (function/epitope test). Designs are dropped or redesigned on the results.

**Before the final pick.** A1 and A2 are completed on everything still kept, including with the predictor that was held back from selection. The A4 consensus rule, a rule stated before looking at results and applied uniformly, is then applied. The leads next go through A9 (native-context checks), A6 (specificity panel) and A7 (binding-dead control mutants).

**Remaining items.** Five checks wait until this stage: A10 (pose persistence), A11 (physics-lite interface metrics), B5 (protease exposure), B6 (stability proxies) and B9 (immunogenicity).

**Write-up.** The markdown dossier closes the sequence. However tight the schedule, time is always left for its ninth topic, which lists what was not checked and why.